A journalist covering AI companies is puzzled that a team which sorts security alerts could have any bearing on when a new product comes out. Anthropic's article "How Anthropic's cybersecurity team built a threat detection platform with Claude Code" gives the link. It says that Anthropic's Responsible Scaling Policy ties product releases directly to security commitments. Because of that tie, the Detection Platform Engineering team, whose technical lead is Jackie Bow, helps determine what the company can safely ship. The team's daily work is defensive: monitoring systems, triaging alerts and investigating anomalies. Anthropic calls this work foundational for a company building increasingly capable AI models. For her story, the journalist can attribute the claim to Anthropic and keep its wording: the team "helps determine" what can safely ship.